When the finance director left a software consultancy, the office manager, Ben, had her role removed in the Claude Console and considered the handover finished. Weeks later he realized that her address was still the billing email on the account.

This is expected behavior. Removing an Admin or Billing role in the Claude Console does not automatically update the billing email held in Anthropic's payment processor. The role change and the billing email are handled separately. To modify the primary billing email address, or to add more billing contact emails, Ben should contact Anthropic's Support Team, as described at https://support.claude.com/en/articles/9015913-how-to-get-support. He can ask for the departed director's address to be replaced and for a second contact to be added. The same step applies whenever someone whose address is the billing email loses an Admin or Billing role.